**Deleting idle SSH and WSL Code sessions in Claude Desktop**

Removing idle Code sessions that ran over SSH or in WSL takes two Claude Desktop keys, set together in the same configuration. One is `codeSessionRetentionDays`, without which the second does nothing. Deletion is permanent and can start quickly: once the second key reaches a device, any session already beyond the period plus 7 days may soon be gone. The files kept on the SSH host or inside WSL are not removed. That second key, which arrived in v18.19841.1 (2026-12-01) and stays off at any value other than `true`, is the boolean `codeSessionRetentionIncludeSshAndWsl`, written `sessionRetention.codeIncludeSshAndWsl` in JSON.